**New to the Anthropic Ruby SDK here. What does a basic two-turn chat with a message thread look like?**

A message thread (beta) holds the conversation on the server. Create it once, then call `send_message` for each turn:

```ruby
thread = client.beta.messages.thread(
  model: "claude-sonnet-5-6",
  max_tokens: 1024,
  system_: "You are a concise travel guide."
)

reply = thread.send_message({role: :user, content: "Name one thing to see in Lisbon."})
puts reply.content.grep(Anthropic::Models::Beta::BetaTextBlock).first&.text

reply = thread.send_message({role: :user, content: "How do I get there from the airport?"})
```

Note the trailing underscore in `system_`. The second `send_message` sends the airport question alone and continues from the first reply, so you don't rebuild a history array. If the conversation needs tools, `thread.tool_runner` runs the tool loop over the same thread.